**Split metadata: what changes in the documents and for applications**

Split metadata has the OAuth metadata documents of a tunneled MCP server list two kinds of hostname: one for browsers and a tunnel hostname, which only Claude can connect to. Claude Enterprise offers it for setups where no case for Tunnel OAuth configuration (the connector setting that stores the URLs) applies. Expect two effects. The `issuer` changes for each application that validates it, and members who are already connected might need to connect again.